# Decision Guide: Does Your Zoom Windows App Need Raw Frames, and How Many?

Developers building a custom meeting interface with the Zoom Meeting SDK on Windows can choose from three approaches, according to the Meeting SDK (Windows) skill of the Zoom plugin (found in Anthropic's knowledge-work-plugins GitHub repository at `partner-built/zoom-plugin`). They are SDK-Rendered with `ICustomizedVideoContainer`, Self-Rendered with `IZoomSDKRenderer` and raw data, and Hybrid, which combines the other two. Raw frames are the decoded YUV420 pixel data for a participant, delivered as `YUVRawDataI420*`. The questions below follow the skill's recommendations.

**Will you change how the video looks?** Applying effects or filters calls for Self-Rendered, since SDK rendering gives no access to raw frames.

**Are you writing the renderer yourself?** A custom rendering engine, whether on D3D11, OpenGL, Vulkan or GDI, belongs under Self-Rendered, as does any project that demands full pixel control.

**Must participants appear in separate windows?** The skill recommends Self-Rendered. SDK-rendered elements are regions in a single container and cannot be popped out individually.

**Are you running computer vision or machine learning on the video?** That work is also listed under Self-Rendered.

**Do you need raw frames for only a specific purpose?** Choose Hybrid if you want the SDK's easy rendering for the main meeting view and raw frames just for a task like recording or a single pop-out window. In Hybrid, raw pixel access and custom effects cover selected users, and the skill rates rendering effort, CPU usage and code complexity as medium, compared with high effort and complexity for Self-Rendered.

**Did every answer come back no?** SDK-Rendered is the remaining option, with the SDK drawing the video and your code handling layout.